To write to an XO Medtech contact in their own voice, a user can have an outreach email or LinkedIn message drafted, or redrafted, from one of their saved voice prompts. Adding a new voice prompt to the saved ones is part of the same job. The XO Medtech plugin for Claude handles both through the skill named `draft-in-my-voice`.